**Agent versions in Claude Managed Agents (Go SDK)**

In Claude Managed Agents, an agent is the persistent object that holds a model, a system prompt and a set of tools. Each version of that object is immutable. An update that changes the agent does not edit the existing version in place. It produces a new version, and the earlier one stays as it was.

The Go SDK exposes agents under the beta namespace `client.Beta.Agents`. An update takes the agent ID and a params struct that carries the agent's version in `Version` next to the field being changed:

```go
updatedAgent, err := client.Beta.Agents.Update(ctx, agent.ID, anthropic.BetaAgentUpdateParams{
    Version: anthropic.Int(agent.Version),
    System:  anthropic.String("You are a helpful coding agent. Always write tests."),
})
if err != nil {
    panic(err)
}
fmt.Printf("New version: %d\n", updatedAgent.Version)
```

Two values come back: the updated agent and an error. The number of the new version is the integer `updatedAgent.Version`, which is why the `%d` verb fits.

Because versions accumulate, an agent has a history that can be read. `client.Beta.Agents.Versions.ListAutoPaging` returns an iterator over all versions:

```go
iter := client.Beta.Agents.Versions.ListAutoPaging(ctx, agent.ID, anthropic.BetaAgentVersionListParams{})
for iter.Next() {
    version := iter.Current()
    fmt.Printf("Version %d: %s\n", version.Version, version.UpdatedAt.Format(time.RFC3339))
}
if err := iter.Err(); err != nil {
    panic(err)
}
```

`iter.Next()` advances the loop, `iter.Current()` yields one version, and `iter.Err()` is checked once the loop has ended.